After a meeting, you may hold a transcript or some rough notes and need slides. At other times you may have voice memos and notes scattered in several places, and need a polished document. In either situation Claude can produce the deliverable from that raw input: a slide deck in the first case, a finished report in the second. The feature for this is Claude Cowork, which is offered on paid Claude plans.